Whether a sectoral collective agreement reaches a company that has no union is one of the points a business hiring abroad puts to its local lawyers. It also needs to learn if works council, union or collective bargaining requirements exist, the headcount at which they start to apply, and which consultation or co-determination rights come with them. Outside counsel receives these questions under the employee-representation item of the briefing request in Anthropic's international-expansion skill, which belongs to the employment-legal plugin.